**Q: Last write wins, I assume? If a deny and an allow both exist for one tool call in Claude Managed Agents, which does the Python reference loop follow?**

It's the reverse. The reference custom tool loop treats the first processed `user.tool_confirmation` event for a call as the decision, whoever sent it. Processed matters: a confirmation without `processed_at` is only queued, the server can still drop it, and the loop ignores it for the time being. If the deciding confirmation is an allow, it ends any approval prompt that is still open for that call.

Because the sender isn't restricted to your approval screen, a script holding an API key, a Claude API access token or a self-hosted worker's cloud credentials could be first. Keep such credentials away from scripts.